Microsoft Foundry is one of the seven platforms that support Claude's Messages API, the interface for direct model prompting. Its status there is "Available", and its scope is all models. The Claude API carries that identical status and scope, so Microsoft Foundry has no listed model exclusions for the Messages API that would set it apart from the Claude API.